# How to limit the OAuth scopes Claude Code requests from an MCP server

An OAuth scope is a named permission, such as `chat:write`. When a remote MCP server's authorization server offers more scopes than you want to grant, pin an approved list with `oauth.scopes`, which is the supported control for this in Claude Code.

## Pin the list

Add `scopes` to the `oauth` object of the server's config. The value is a single string with spaces between scopes, matching the `scope` parameter of RFC 6749 §3.3.

```json
{
  "mcpServers": {
    "slack": {
      "type": "http",
      "url": "https://mcp.slack.com/mcp",
      "oauth": {
        "scopes": "channels:read chat:write search:read"
      }
    }
  }
}
```

This list outranks the scopes discovered at `/.well-known` and also `authServerMetadataUrl`, the setting that points Claude Code at a specific metadata URL.

Expect one possible addition. If `offline_access` appears in the authorization server's `scopes_supported`, Claude Code appends it to your list, which lets the access token be refreshed without another browser sign-in.

## Add a scope later

A tool call that needs a scope you left out may get a 403 `insufficient_scope` response. The call can then fail with a `needs additional permissions` message naming the scope, and `/mcp` lists the server as needing authentication. Signing in again requests the same pinned list, so change the list first:

1. Add the named scope to `oauth.scopes`.
2. Restart Claude Code.
3. Run `/mcp` and authenticate the server again.

## Leave it unset

Without `oauth.scopes`, the MCP server decides the requested set, and Claude Code doesn't ask for the entire `scopes_supported` catalog found through automatic discovery. The exception is a configured `authServerMetadataUrl`: the `scopes_supported` in that metadata becomes the requested scopes.